*A developer reviewing a pull request asks:* "This code detects rate limiting by searching the exception message for text. Surely the Claude Java SDK has proper exception types? What are they called?"

It has them. The Claude API Java SDK provides typed exceptions, and their package is `com.anthropic.errors`. Among them are `RateLimitException`, `NotFoundException` and `AnthropicServiceException`, and the package holds others beyond those three:

```java
import com.anthropic.errors.AnthropicServiceException;
import com.anthropic.errors.NotFoundException;
import com.anthropic.errors.RateLimitException;
```

For the pull request, replace the string search with a `catch (RateLimitException e)` block around the call. These classes are not under `com.anthropic.core` or `com.anthropic.models`, so check that the import begins with `com.anthropic.errors`.